A newly hired systems administrator at a logistics firm has been asked to stop staff from linking work email and calendars to their personal Claude accounts. Before he starts, he wants to know whether his role allows the change and what has to be set up first.

The control he needs is "Restrict verified-domain connectors to your enterprise," which lets only Claude accounts in the organization connect supported services with an email address on the company's verified domains. It is available on the Claude Enterprise plan to Owners, Primary Owners, and custom roles with the Identity & Access permission set to Manage. If he holds a custom role, that permission must be at Manage. There is also a prerequisite: the Enterprise organization needs at least one verified domain before the setting can be turned on.